**Auto and Bypass permissions modes on sensitive sites in the Browser pane**

Auto and Bypass permissions modes normally skip the permission card that Claude Desktop shows before Claude uses an unapproved external site in the Code tab's Browser pane. They don't remove every prompt. On financial sites, high-risk sites, and internal company sites, Claude might ask for your approval even in these two modes, and it sometimes asks for each action.